After enough time immersed in a body of research, a reader often stops seeing what each school of thought leaves underdeveloped. When Claude maps a literature review by grouping papers into argument clusters, it names these gaps for every camp: the points that group consistently undertheorizes, as Claude reads them. They are listed in the blind-spot section of each cluster's panel.